**Corrections to a draft slide titled "What the Admin API gives us"**

A consultant prepared one slide for a client that has both a Claude Console (Claude Platform) organization and a Claude Enterprise (claude.ai) organization. An editor marked four lines.

*Draft: "One URL, one key, everything included."*
The URL part holds up: all Admin API endpoints start with `https://api.anthropic.com/v1/organizations/`. The rest does not. The two organization types authenticate with different Admin API keys, and the organization type decides which endpoints are open.

*Draft: "Manage rate limits and workspaces for claude.ai users."*
Move this line to the Claude Console column. Workspace, API key and rate limit endpoints are unavailable to Claude Enterprise organizations. The same goes for the other endpoints on the Admin API page, apart from those listed as shared.

*Draft: "Set spend limits and manage plugins in either organization."*
Both are Claude Enterprise features of the Admin API, and a Claude Console organization cannot call them. The Enterprise-only list also includes project tags and Claude Tag, each of which needs a beta label, and Claude Academy enrollments. Add a footnote for enrollments, which are not offered to organizations with HIPAA readiness enabled.

*Draft: "Reporting is for Console only."*
This undersells the overlap. The Usage and Cost Analytics API supplies usage and cost reports to both organization types, and Claude Enterprise has a second route through the Claude Enterprise Analytics API. The shared column should also list the IP allowlist endpoints, which both types can use and which are in beta.